Before launch, the engineer on a sports-statistics app writes a checklist of ways that a schema-bound request can end in a refusal despite having substitute models. The app uses JSON output for tables and strict tools for lookups.

On the Claude API, server-side fallback (beta, header `server-side-fallback-2026-07-01`) can return a refusal with no further attempt when a request uses structured outputs or strict tool use and the requested model or a fallback model is later than Claude 5.5. Four cases belong on the checklist.

With or without streaming:

1. The refusal follows output that didn't match the schema.
2. The requested model accepts the schema, but the API can't enforce it on the fallback model.

Only on a stream:

3. The refusal cuts off a strict tool call.
4. Text was already delivered, and the request has a JSON output format.